How conversations from Claude for Government Web show up in Claude Desktop depends on the app version and on whether your organization's settings give you Chat when the import runs. Without Chat, or on any version earlier than 1.28929.0, they don't come in as chats. With both Chat and Cowork turned off, the sidebar won't list them at all, and the remedy is to request Cowork from your administrator. In these cases the conversations are imported as Cowork tasks.